# Decision guide: fix it yourself or ask the runner's administrator?

Developers whose Claude Code cloud sessions run in a self-hosted environment (public beta on Team and Enterprise plans) depend on runners that someone in their organization operates. These three messages each have a step for the developer and a step for the administrator.

**The session won't start and says `This runner couldn't read`.**
The git host told the runner's git credentials that the repository was not found.
- If the repository doesn't exist, start a new session with the right one.
- If it exists but the runner can't reach it, ask the administrator to give the runner's git credentials read access, then start a new session.

**A turn in claude.ai/code fails with `This model needs a newer version of Claude Code`.**
The runners launch sessions with a Claude Code version older than the chosen model requires, so the API rejects the request.
- As a developer, pick a different model in the session for now.
- As an administrator, upgrade the runners to the version named in the message or a later one.

**The session shows `The server has refused to renew this session's access to the model`.**
The session's `CLAUDE_CODE_OAUTH_TOKEN` has expired, and requests for a replacement are getting HTTP 400. Turns fail in the meantime.
- Waiting may work, because the runner keeps requesting a token while the session's process runs. Recovery is announced by `The server renewed this session's access to the model`. If turns keep failing, the process eventually exits, with a failure such as `The session process exited with code 1`.
- Starting a new session lets you continue without waiting.
- When the new session fails too, check whether your own proxy or gateway produced the 400. The runner's log line is `the server has refused to renew the inference_token`. If neither did, contact your Anthropic account team with the first session's ID.